During guided setup, an advisor picks which partner systems to connect from among Addepar, BlackRock, Charles Schwab, Envestnet, iCapital, Orion, Wealth.com, Wealthbox and Zocks. Those nine are the partners that Anthropic's README names as tested with Claude for Financial Advisors, its plugin of advisor skills and connectors for Claude Cowork. The README's connector table is longer, at 23 entries.